After limiting his agents to three approved host names, a site reliability engineer tells his manager that no data can leave the sandbox. A colleague asks whether that holds.

It does not. In the `cma-sandboxes` Helm chart for self-hosted Claude Managed Agents sandboxes, `egress.mode: fqdnGke` (GKE only, requiring Dataplane V2) filters where a sandbox connects, not what it sends or which names it looks up. Code inside can still ask the cluster's DNS to resolve any name and send data out in those lookups, to whoever runs the name server of a domain it chooses.

Unlike `publicInternet`, the mode has no list of excluded internal ranges: it trusts each listed name's DNS, so he lists in `egress.fqdnGke.hosts` only hosts whose DNS he trusts. Being hostname-based, it does not match a connection to an IP the sandbox never resolved, or to an address a permitted name resolved to earlier.